**`modelPricing` rows keyed by a built-in model ID**

In Claude Code's managed `modelPricing` setting (v2.1.242 or later), the key of an `overrides` row decides which models get its rates. A key counts as a built-in model's ID when Claude Code itself uses it for a built-in model. That includes the model's own ID, such as `claude-sonnet-4-6`, and its Amazon Bedrock, Google Cloud Agent Platform, or Microsoft Foundry ID. Such a row applies to every dated snapshot ID and provider-specific ID of that model, unless another row's key matches a model ID exactly.